**`client.organization().api_keys()` in the Anthropic Rust SDK**

`client.organization().api_keys()` has exactly three methods in the Anthropic Rust SDK. `retrieve` calls `GET /v1/organizations/api_keys/{api_key_id}` and `update` calls `POST /v1/organizations/api_keys/{api_key_id}`, both returning `ApiKey`. `list` calls `GET /v1/organizations/api_keys` and returns `Page<ApiKey>`. Neither a `create` nor a `delete` method exists on this accessor.

```rust
client.organization().api_keys().retrieve(p).await // p: ApiKeyRetrieveParams -> ApiKey
client.organization().api_keys().update(p).await   // p: ApiKeyUpdateParams -> ApiKey
client.organization().api_keys().list(p).await     // p: ApiKeyListParams -> Page<ApiKey>
```